A finance manager has a colleague's draft in front of him: one fully specified rule that would merge a wallet's fee entries into daily totals. Before approving it, he wants to know precisely which entries it would capture.

The TRES Finance plugin for Claude Code splits this work between two skills. `tres-rollup-rules` discovers and proposes rollup rules, which consolidate repetitive sub-transactions into one entry per interval. It does not handle his request itself. For computing the exact impact of a single, already-specified rule, or for reviewing submitted or pending rules, it hands off to a separate skill, `tres-rollup-review`.

Requests such as "review this specific rule" or "what would this rule match" are routed to `tres-rollup-review`, so either phrasing reaches the skill suited to his question.